**Migrating a Messages API request to Claude Sonnet 5.6: changing the thinking setting**

Claude Sonnet 5.6 always has thinking on. Thinking is the reasoning Claude does before it gives an answer, and on this model a request cannot turn it off. Anthropic announced this in its changelog on December 21, 2026, and described it as a breaking change from Claude Sonnet 5.5. Requests that skip up-front thinking should therefore be updated before an app switches models.

1. **Find the affected requests.** Search your code for Messages API calls that set `thinking.type` to `between_tools`, a setting that skips up-front thinking. The relevant part of such a request looks like this:

```json
{
  "thinking": { "type": "between_tools" }
}
```

2. **Know what happens if the setting stays.** Claude Sonnet 5.6 rejects it. A request to that model with `between_tools` returns a 400 error.

3. **Replace the value.** Anthropic's advice for apps that use the setting is to set `thinking.type` to `adaptive`, and to do so before switching to Sonnet 5.6.

4. **Switch the model.** The API model ID for Claude Sonnet 5.6 is `claude-sonnet-5-6`. After both edits, the two fields read as follows, with the rest of the request omitted:

```json
{
  "model": "claude-sonnet-5-6",
  "thinking": { "type": "adaptive" }
}
```

With `adaptive` set, Claude Sonnet 5.6 decides how much to reason before it answers. The order of steps 3 and 4 matters, because changing the model ID while `between_tools` is still in place produces the 400 error described in step 2.